**Q: Aren't `default` and `slack_default` the same source in the Claude Tag API?**

No. A source names the level that a setting's value comes from. `slack_default` means your organization's Slack defaults, `default` means the built-in default, and neither carries an ID. The other four types do, and that field is never `null`:

* `slack_channel`: the channel, in `slack_channel_id`
* `slack_workspace`: the workspace or settings stored on its Grid, in `slack_workspace_id`
* `slack_parent_channel`: the parent that a code channel was started from, in `slack_channel_id`
* `slack_grid_channel`: the same channel under another Grid workspace, in `slack`, which holds Slack's own `workspace_id` and `channel_id`

```json
{"type": "slack_workspace", "slack_workspace_id": "slws_011CZkZnWa7xPc3uJfZe5LgT"}
```

The Claude Tag API is a beta for Claude Enterprise organizations only.